A support engineer, Mei, is reproducing a bug for a teammate. Both have the same Claude Code plugin installed, and it relies on another plugin called `secrets-vault` within the range `~2.1.0`. She needs to know which release that range actually picked on her machine.

Claude Code reports this from the shell:

```bash
claude plugin list
```

A plugin dependency is another plugin that a plugin relies on, and its version constraint is a semantic-version range. For git-backed dependencies, Claude Code resolves the range to the highest matching git tag. In the `claude plugin list` output, a tag-resolved dependency shows its version followed by a 12-character commit suffix, such as `2.1.0-8713c5b11005`. Here `2.1.0` is the resolved version and `8713c5b11005` is the commit suffix. Mei and her teammate can each run the command and compare the two strings.